`configs`, `cache_control` and `allowed_callers` are the optional fields on a client toolset entry (`computer_toolset_20260801` or `browser_toolset_20260801`) in the Claude Messages API. `configs` adjusts individual member tools. `cache_control` sets a prompt-cache breakpoint and belongs on the entry only, never on a member. `allowed_callers` accepts just `["direct"]`.

```json
{
  "type": "browser_toolset_20260801",
  "configs": {
    "javascript_exec": { "enabled": true }
  },
  "cache_control": { "type": "ephemeral" }
}
```